**Two routes for plugins into an organization**

Some plugins in a Claude Enterprise organization arrive by upload, and others are synchronized from a Git repository that someone connected. Either way they end up in a container owned by the organization or held personally by a member, and the Plugins API calls that container a marketplace. The route is recorded as the marketplace's source: `github`, `gitlab` and `public_git` mark Git synchronization from a repository the owner connected, while `manual` marks uploads. Manual uploads happen in claude.ai; the Plugins API is a second upload path for organization marketplaces only.